**Why does Claude Code sometimes say "Press ← again to open agents" instead of just switching?**

You pressed `←` within two seconds of a deletion that emptied the prompt, or of moving through prompt history. Claude Code v2.1.218 added a guard for those moments. It shows `Press ← again to open agents`, or `Press ← again to go back to agents` when you are attached to a background session, and switches only on a second press at least a second later.

The destination is agent view, the research-preview screen that lists background sessions. Before v2.1.218 the first press switched immediately. The same release also stopped a `←` that arrives inside pasted or scripted input from triggering the switch.